Sending a Claude Docs, Sheets or Slides file to Google Drive, saving a file from an artifact's page, and exporting a Claude Docs document from its claude.ai page all share one type in the Compliance API feed (GET `/v1/compliance/activities`). Exports that Claude or an artifact's code makes through the Claude Docs connector belong to it as well. The activity count does not equal the export count, since a single export may log several activities and some code-driven exports by an artifact log none. The type is `claude_artifact_exported`.